Whether the user expects Claude to follow a piece of text decides where it goes in a Claude API conversation. If the user wants a file obeyed, it may be sent inside a user message. If the user would not count on Claude trusting it, because others can edit the file or because it is stored memory, deliver it solely in a `tool_result`. The question comes up with preserved thinking on models such as Claude Fable 5.2, where earlier reasoning is checked against the prior conversation and new content is therefore appended at the end.